`"github.com/anthropics/anthropic-sdk-go/v2"` is the import path of the Anthropic Go SDK for the Claude API, and its package name in code is `anthropic`, as in `anthropic.NewClient()`. A second import, `"github.com/anthropics/anthropic-sdk-go/v2/option"`, provides the `option` package, which holds settings for the client such as `WithAPIKey` and `WithHeader`.

```go
import (
    "github.com/anthropics/anthropic-sdk-go/v2"
    "github.com/anthropics/anthropic-sdk-go/v2/option"
)
```